A platform engineer notices that a helper accepts two settings that contradict each other. She also finds a setting that the library has been silently ignoring. Her draft fix prints a warning to the terminal for the first and rejects the second outright.

The CLAUDE.md contributor guide in Anthropic's anthropic-sdk-rust repository changes both parts of her plan. Two options that conflict are an error, not a warning, so the contradiction should fail. The ignored option needs more care: rejecting an option that the SDK used to ignore is a breaking change, so she has to deprecate it first.

Two more rules shape whatever she writes. Secrets stay out of errors, logs and debug output, and library code never prints to stdout, the standard output stream.